Enabling adaptive thinking from Java takes a single builder call, with no union wrapper to construct by hand. Adaptive thinking lets Claude 4.6+ models choose dynamically when and how much to think. Import the class from `com.anthropic.models.messages`, build an instance, and hand it straight to the request builder:

```java
import com.anthropic.models.messages.ThinkingConfigAdaptive;

.thinking(ThinkingConfigAdaptive.builder().build())
```

This compiles because the Claude Java SDK gives `MessageCreateParams.Builder` a `thinking` overload whose parameter type is `ThinkingConfigAdaptive`.